**`ownedSession()` in the road trip planner**

`ownedSession()`, defined in `src/lib/client.ts` of Anthropic's road trip planner quickstart, validates the session ID that arrives in the browser's cookie. The session has to resolve, belong to the planner agent recorded in `claude-lock.json`, and still be live; an ID pasted from another app gets a 403. Every route applies the check because the cookie is input: its ID goes straight into an API path, and the server's Anthropic credentials can read every session in the workspace.